**Five Misconceptions About Claude API Cost Reports**

The `/claude-api cost-optimize` workflow ends in a written report on *levers*, meaning changes that cut cost per completed task. These beliefs about that report are wrong.

**"An audit that changes nothing has failed."** If no lever clears the ranking floor, the correct changes deliverable is "no changes recommended". The workflow treats this as a successful outcome, and manufacturing a lever to look productive is the error.

**"The biggest saving is the first thing to do."** The top row of the shortlist is simply the lever with the highest savings ceiling. Diffs follow another order, numbered free wins -> effort/budgets -> model. The table's caption, "ranked by savings ceiling, not application order", says so explicitly.

**"Last quarter's prices are close enough."** Remembered rates are never used. Each per-model price in an estimate is taken from Anthropic's Pricing page.

**"The report should lead with its recommendations."** It leads with assumptions: scope, quality bar, baseline, platform, and the pages fetched together with their dates. The token profile comes second. Those two parts, with the chosen levers and the measured expectation of each, form the core of the cost profile and plan.

**"The skeleton is either a loose suggestion or a rigid form."** It is partly fixed. The order of the report's parts and the columns of the shortlist table are required, and everything else is flexible. The fixed order ends with the next step or approvals needed, which is a request for measurement budget, an eval prerequisite, or the statement "no changes recommended".